**Decision guide: what to tell the owner when QuickBooks data looks wrong**

Skills in Anthropic's Small Business plugin follow a shared QuickBooks report traps file. Several of its rules pair a warning sign with a specific statement to the business owner.

**Does a product breakdown fall well short of income?** Add up the breakdown and set it against income for the same period before drawing anything from it. Where it covers materially less than the profit-and-loss report, Trap 5 requires the skill to name the share covered before it gives its first conclusion.

**Is there a negative figure in an accounts payable aging summary?** Trap 6 reads this as a sign that vendor credits were netted into the aging buckets. The skill says the vendor holds a credit and does not present negative overdue money. The file calls this the payables twin of the `ap-processor` skill's rule that "a vendor total is a net figure," a rule that extends the same reading to any aging source.

**Is `totalCogs` 0 while expenses are not?** Costs booked to an operating expense account never flow into `totalCogs`, the cost-of-goods-sold total, which can make gross margin read 100%. The skill reports that the books have no cost-of-goods split.

**Do the payroll readiness call and the employee list disagree?** Trap 7 has the skill read both, use the employee list for the roster since it returned rows, and state the two answers to the owner in one line so the contradiction is recorded. No run is staged while readiness says not ready, regardless of the list. The disagreement goes to the connector and is not worked around.